**Keeping a workspace ID after moving scripts to Bedrock**

Aisha maintains automation scripts that export a workspace ID before calling the `ant` CLI, the official Claude Platform command-line tool. Her team is switching those scripts to Amazon Bedrock, and she wonders whether the ID will quietly disappear from the requests.

It won't. With Bedrock in use, `ant` still takes the value of `--workspace-id`, or of the `ANTHROPIC_WORKSPACE_ID` environment variable, and sends it as the `anthropic-workspace-id` header:

```sh
export ANTHROPIC_BEDROCK_REGION=us-east-1
export ANTHROPIC_WORKSPACE_ID=wrkspc_...
ant beta:bedrock:agents list
```

Aisha should use the flag or that variable for the job. Adding the header by hand through `ANTHROPIC_CUSTOM_HEADERS` would not work, because `ant` does not apply that variable on Bedrock.